**Where a left click lands in the Claude API's computer toolset**

The position of a left-button click in the Claude API's beta computer toolset depends on whether `coordinate` is present. With it, the button is clicked at that (x, y) location, measured in pixels. Without it, the button is clicked wherever the cursor is at that moment. The action that works this way is `left_click`, and the beta Messages reference calls its input type `BetaComputerLeftClickInput`.

```
name: "left_click"
input: BetaComputerLeftClickInput
```